**Describing a Google Cloud Storage bucket for External Storage**

To have Anthropic write inference data to a Google Cloud Storage bucket that your organization owns, you tell the Anthropic Terraform provider three things: what the bucket is called, which project holds it, and where it is located. These map to the optional strings `bucket_name`, `project_number` and `region`. All three sit in the `gcp` block under `provider_config` on the resource `anthropic_beta_external_storage`. The provider is in public beta.

```terraform
provider_config = {
  gcp = {
    bucket_name    = "acme-safety-retention"
    project_number = "<project number>"
    region         = "us-east5"
  }
}
```